A market researcher has to profile twelve competing companies before a planning meeting. The profiles do not depend on one another, and working through them strictly one after the next seems slower than it needs to be. He asks whether an AI tool can divide a big job and handle the parts at the same time.

Claude Cowork does this with sub-agents, one of the key capabilities in Anthropic's Claude Cowork product guide. Sub-agents are how Claude Cowork breaks large tasks into pieces and runs those pieces in parallel, meaning side by side instead of in sequence. The guide's stated purpose for this is to streamline work. A large assignment like the researcher's, made of separable parts, is the kind of task that can be broken into pieces this way.